An API key stored in the `ANTHROPIC_API_KEY` shell variable is what authenticates the sample request for retrieving an organization invite from the Claude API. The key travels as a bearer token: it follows the word `Bearer` in the header `Authorization: Bearer $ANTHROPIC_API_KEY`. That is the form the Claude API reference shows for Get Invite, the beta endpoint at `/v1/organizations/invites/{invite_id}`.